During code review on a language-tutoring app, someone flags an odd dated string in the request settings, `managed-agents-2026-04-01`, and proposes deleting it as leftover debugging. The app uses an agent to grade written exercises on the company's own servers.

The string should stay. It is a beta header. On the Claude API, beta headers give access to experimental features and new model capabilities before they become part of the standard API. A feature in that stage names the header that it needs, and the header is how an application gets access to it early.

In this app the feature is Claude Managed Agents with self-hosted workers, which are processes that claim agent sessions and run their tool calls on your infrastructure. Those workers are in beta on every model, on the Claude API and Claude Platform on AWS, and `managed-agents-2026-04-01` is their required header.